**Q: Before anyone touches the repo, my lead wants a list of everything that would fail on Claude Sonnet 5.6. Is there a dry run?**

The `/claude-api` command can give you one. This prompt asks Claude to report what would break on Claude Sonnet 5.6 while leaving your files alone:

```text
/claude-api list what breaks moving to claude-sonnet-5-6. Don’t edit code.
```

Once your lead has reviewed the list, the same command can perform the migration of the existing project:

```text
/claude-api migrate this project to claude-sonnet-5-6
```

The first form only reports, and the second changes code. In both, `claude-sonnet-5-6` is the model ID of Claude Sonnet 5.6 on the Claude API.